Three documents are what a researcher holds after finishing the last individual skill in the Bio-Research plugin's scientific-problem-selection skill. One is a 4-6 page Integrated Project Plan that includes timeline, milestones and resource requirements. Another bundles Communication Materials, namely the 3-slide presentation, 1-page summary, elevator pitch script and audience-specific talking points. The third is Living Documents. Skill 8, Integration and Synthesis, calls the whole set the Complete Project Package.